# Who the user is in Claude Desktop on third-party (3P)

Claude Desktop on third-party (3P) identifies people at two levels: an account, which some deployments require and others don't, and a device identifier, which every installation has.

**Accounts.** When the app uses your cloud provider or gateway and is configured from MDM (device management), a local file, or a bootstrap server, users need no Claude account. Under the Enterprise Admin Console, users sign in with a Claude account, and that sign-in is how they receive their settings. With the Claude API, users can sign in with Claude Console. Claude for Government users sign in with a Claude for Government account.

**The device identifier.** On its first launch in 3P mode, the app generates a random identifier for the device and OS user account. It stores the value in a file called `ant-did` in the application-data directory. No name or email address is in it. A sign-in changes what Anthropic can infer: once a person signs in to Claude or Claude Console from the app, Anthropic can link the identifier to that account or its organization.

**When the identifier travels.** Three channels carry it:

1. Telemetry. While essential or non-essential telemetry is on, the app sends the identifier to Anthropic with an organization ID.
2. Update checks. On macOS and Windows, these send the identifier until you turn off auto-updates.
3. Usage analytics reports, in Enterprise Admin Console deployments.

Two platforms add a further link. On Claude Platform on AWS and on Claude Models on Google Cloud (Anthropic managed), Anthropic can link usage metrics to your organization's workspace.